While troubleshooting, a helpdesk technician had several developers restart Claude Code with `claude --safe-mode`. Afterwards the team's dashboard of active add-ons listed entries for those sessions that, the developers insist, never ran.

Both accounts can be right. The dashboard is built on `claude_code.plugin_loaded`, the OpenTelemetry event that Claude Code normally logs once per enabled plugin at session start. In safe mode, the event also fires for plugins that don't load, so its presence doesn't prove that a plugin was active in that session.

The `safe_mode` attribute separates these cases. It is `"true"` when the session was started with `--safe-mode` and `"false"` otherwise. To keep the inventory accurate, the dashboard's owner should exclude events where `safe_mode` is `"true"`. The attribute requires Claude Code v2.1.169 or later, so events from older versions can't be filtered this way.